# Briefing: processor settlements in month-end-prep, Step 3

**Scope.** Step 3 of the month-end-prep skill, part of Anthropic's small-business plugin, compares what payment processors paid out with what the bookkeeping ledger recorded. It fetches settlement reports from PayPal, Square, Stripe or Shopify, whichever are connected, for the same calendar month as the close.

**The bank feed comes first.** A processor payout that arrives through a bank feed is already a line in the ledger. What remains open is whether that line has been matched. The skill therefore has Claude find unreconciled bank lines naming a processor and list them, processor by processor, as the action items before doing any CSV match.

**Where that check applies.** It needs a ledger whose bank feed carries a reconciled state. Xero usually qualifies, and QuickBooks bank-feed lines qualify when the connector exposes them. Two ledgers skip it. MYOB has no bank side, and Zoho Books shows balances but offers no list of bank transactions, so closes on those ledgers move directly to the CSV match.

**The figure to match.** The skill warns, "Compare net to net, or every line looks broken." A processor's report shows the gross sale, and the ledger shows the deposit that reached the bank after fees. Pairing those two leaves a discrepancy on every row equal to the fee. The correct figure from the processor is its net payout, meaning gross minus fees.

**One-sided items.** Some entries have no counterpart. A settlement with no corresponding ledger deposit gets the flag "missing in the ledger." A ledger deposit for which no settlement exists gets the flag "deposit not in processor data."